Plugins for Claude Tag come from two places: Anthropic provides them for common tools and processes, and an organization can add its own from a skills repository. A plugin is a packaged set of skills, so organization-wide skills are given to Claude by packaging them as one. Adding a plugin to the organization's library on claude.ai makes it available to Claude, not active. It takes effect only where it is added in Claude Tag, such as on the **Skills and plugins** tab or in a bundle.